# Troubleshooting: automatic Code Reviews stopped after adding a Claude Approvals policy

**Symptom.** Pull requests in a GitHub repository used to get an automatic review from Code Review. After a `.claude/approvals.yml` policy file merged, the reviews no longer arrive.

**Background.** Two different agents are involved. Code Review is a Claude Ship agent that can review every pull request automatically. Claude Approvals, also part of Claude Ship, is a pull request check that reports who still has to approve, following a policy file in the repository. Approvals is in public beta for Claude organizations on Team and Enterprise plans, and it works on github.com, including GitHub Enterprise Cloud.

**Cause.** When each file that a pull request changes is under a directory with a policy file, automatic Code Reviews normally stop for that pull request. The exception is when a rule for those files names the `claude/code_review` classifier. A classifier is a model's judgment on a question about the change.

**A common wrong guess.** A check title that begins with **(observe mode)** means that the policy wasn't enforced when the check ran, so it can seem that the policy isn't responsible. The stop on automatic reviews applies to policies in observe mode just as it does to enforced ones.

**Fix.** Add `claude/code_review` to a rule that covers the changed files. One place for it is the rule's `advisory` key:

```yaml
# .claude/approvals.yml
version: 1
mode: observe
rules:
  - purpose: "A change takes two people, and Claude doesn't approve."
    paths: ["**"]
    verdict: { claude: comments, seats: 2 }
    advisory: [claude/code_review]
```

Here `paths: ["**"]` matches every file, and the `advisory` line keeps automatic Code Reviews. If your rule has narrower `paths`, confirm that the rule naming the classifier is one for the files that the pull request changes.